When a project is complex enough to split into several lines of work that run in parallel, Claude can coordinate those workstreams for you. The feature that does this is Claude Cowork, found in Claude Desktop for macOS, Windows and Linux (beta). No terminal is involved, because tasks are handed off through a visual interface. A Pro, Max, Ultra, Team or Enterprise subscription is needed, since Cowork is offered on paid plans.